On third-party providers, or with telemetry turned off, Claude Code 2.1.285 extended auto mode in two ways. Users whose settings default to a different permission mode started seeing the one-time offer to make auto mode their default. With no permission mode configured, Python Agent SDK sessions and `claude -p` runs begin in auto mode just as interactive sessions do, unless a mode is passed with `--permission-mode`.